**`Invalid JSON syntax in settings file` in a Claude Code `/sandbox` error**

`Invalid JSON syntax in settings file` is one reason that Claude Code can give with the error `Sandbox settings not changed`. That error appears when a change made in the `/sandbox` command couldn't be saved to `.claude/settings.local.json`. If the reason starts with this text, fix the JSON in `.claude/settings.local.json`. Other reasons have different fixes: restarting Claude Code in a folder you can write to, or setting the `sandbox` keys in `~/.claude/settings.json`.